# Troubleshooting: Claude Code deep links on Linux

A Claude Code deep link is a `claude-cli://` URL that opens Claude Code in a new terminal window. On Linux, a shell can open one with `xdg-open`, which passes the URL to the handler that Claude Code registers with the operating system:

```bash
xdg-open "claude-cli://open?repo=acme/payments&q=review%20open%20PRs"
```

**Symptom: the shell reports that `xdg-open` is not found.**
The command belongs to the `xdg-utils` package, which minimal server images, containers, and WSL distributions often leave out. Install it with your distribution's package manager, then run the command again. For example:

```bash
sudo apt install xdg-utils
```

**Symptom: the link is clicked or the command runs, and nothing opens.**
The likely cause is that the `claude-cli://` handler isn't registered yet. In an interactive session, Claude Code registers the handler when you send something, not when the session starts. Start an interactive `claude` session on that machine, send any prompt, exit, and try the link again.

A second cause applies to Linux machines without a desktop environment. There `xdg-open` may have nothing to dispatch the URL to, so it can run without opening anything even after `xdg-utils` is installed.

**Symptom: Claude Code opens, but in the wrong terminal emulator.**
The Linux handler honors the `$TERMINAL` environment variable first, then `x-terminal-emulator`, then a list of common emulators. Set `$TERMINAL` to the command name of the emulator you prefer.